**Delivering a short report in Word format**

When the deliverable is a Word file, as with "Write a 2-page report on the benefits of renewable energy", the Claude Messages API request pairs that prompt with a pre-built Agent Skill. Code execution has to be switched on in `tools`, and the model must support the code execution tool. These Python SDK arguments cover the Skill and the tool:

```python
container={"skills": [{"type": "anthropic", "skill_id": "docx", "version": "latest"}]},
tools=[{"type": "code_execution_20260521", "name": "code_execution"}],
```

For Word output, the `skill_id` to set is `docx`.